A directory or a Kubernetes secret can serve as the destination for what the MCP tunnels commands `setup init` and `setup renew-cert` produce (Claude Platform, research preview). A directory is written as `dir:/path` and a secret as `k8s-secret:NAME`. Inside a Kubernetes pod, auto-detection supplies `k8s-secret:mcp-tunnel` as the default, and Helm deployments get `k8s-secret:<release>` from the chart. Anywhere other than a pod, the destination must be given explicitly. The flag that carries it is `--output`.